What an organization manages in Claude Code is protected from user-installed mods (plugins of event handlers that run inside Claude Code) by a built-in guard, in the sessions where that guard loads. Unlike most built-in mods, it can't be switched off by the user, and the order is something an administrator sets through managed settings. Search `/plugin` for it under the name `cc-plugin-sec-default`.